**Q: We're planning a backend that makes a lot of calls to Claude Managed Agents. How many API requests per minute can we send?**

The limit depends on the kind of endpoint. As of September 2026, Claude Managed Agents allows 300 requests per minute on create endpoints and 1,200 requests per minute on read endpoints. Both figures are per organization, so all of your organization's traffic counts against the same numbers.

These are not the only ceilings. Organization spend limits and tier rate limits also apply to Claude Managed Agents usage, so plan around them as well as around the 300 and 1,200 per-minute figures.